Three hundred requests per minute is the ceiling for an organization creating resources in three groups of Claude Managed Agents (beta) endpoints. Calls that do something other than create, such as retrieving, updating, listing or archiving, get double that rate at 600 requests per minute. The scope in both cases is the organization. The groups covered by this 300 and 600 split are Agents, Sessions and Vaults.